Custom tool names in Claude Managed Agents are checked against three rules, and breaking any of them returns a 400. A custom tool, which your application runs instead of Anthropic, can't have a name beginning with `mcp__`, can't have one beginning with `ant__`, and can't share its name with a built-in agent tool. The built-in tools of `agent_toolset_20260401` are `bash`, `read`, `write`, `edit`, `glob`, `grep`, `web_fetch` and `web_search`. A name like `get_weather` passes all three checks.